**Reading session data in a PowerShell status line script**

*How does a PowerShell script get the model name and context usage from Claude Code?*

Claude Code sends JSON session data to the status line script on stdin and displays what the script prints. In PowerShell, parse the input with `$input | Out-String | ConvertFrom-Json`, read the fields as properties, and print with `Write-Host`:

```powershell
$input_json = $input | Out-String | ConvertFrom-Json
$cwd = $input_json.cwd
$model = $input_json.model.display_name
$used = $input_json.context_window.used_percentage
$dirname = Split-Path $cwd -Leaf

if ($used) {
    Write-Host "$dirname [$model] ctx: $used%"
} else {
    Write-Host "$dirname [$model]"
}
```

`Split-Path $cwd -Leaf` reduces the working directory to its folder name. The `if ($used)` check drops the context part when there is no value, which matters because fields may be `null` before the first API response completes.